**Am I right that the Grafana (self-hosted) plugin for Claude Code goes beyond dashboards and queries, into things like alerts and on-call?**

You're right. Five of the plugin's nine tool categories cover that ground. The Alerting tools manage rules and contact points. Incidents tools handle incident creation and activity tracking, while the OnCall tools give visibility into schedules and shifts. Navigation provides deep linking, such as a link to a specific panel. The Annotations tools handle CRUD, meaning create, read, update and delete, along with tag management. The other four categories in the Grafana (self-hosted) plugin are Dashboards, Datasources, Prometheus and Loki.